**If any change breaks the cache, why doesn't every new message in Claude Code wipe it out?**

Position is the reason. A Claude Code request starts with the system prompt, continues with project context, and ends with the conversation. The prompt cache matches the request's opening portion, the prefix, so adding to the conversation at the end leaves the system prompt and project context cached. Changing the system prompt is the opposite case: it comes first, so all the content after it now follows a different prefix and the entire cache is invalidated. That happens, for example, when the set of loaded tool definitions changes.